**Reminding a customer who owes on several invoices**

Sending one person two payment reminders in the same batch looks disorganized, and it may also trigger a spam filter. For that reason a customer with multiple overdue invoices should get exactly one message in the batch, carrying the total amount owed and a list of the invoice numbers involved. Anthropic's small-business plugin gives Claude this rule in its invoice-chase skill, which says that separate reminders to one customer in a batch are never to be drafted.